While vetting a Claude Code plugin that adds a side pane, an administrator named Hana at an architecture firm sees a parenthetical remark in the check's output and isn't sure whether it signals a problem.

She had run `claude plugin validate` on the directory of a mod, a plugin that runs code inside Claude Code. The line in question looks like this:

```text
  ❯ ./register.js hooks: session.start, tool.call, ui.render{component=Pane} (default matcher key: plugin)
```

A `hooks:` line lists the events the mod receives. The note `default matcher key: plugin` describes the hook that comes before it, here `ui.render{component=Pane}`. It means that this hook skips other mods' controls and drawings. Hana continues through the remaining `hooks:` and `calls:` lines, since on Claude Code v2.1.323 or later a long list carries on under the same label.